The C2PA Content Credential on a supported image, video, or audio file from Claude's code execution sandbox is a cryptographically signed manifest embedded in the file's metadata. It is present when you download the file through the Files API on the Claude API. The manifest names Anthropic as the issuer and includes a timestamp. It also records this action description: "Claude provided this file at the request of a user and may have created or modified the file contents." Nothing about you, your organization, or your request is stored in it.